**Per-developer Bedrock costs inside one AWS account**

Attributing Amazon Bedrock spend to each developer does not require a second AWS account. The Claude apps gateway (Claude Code v2.1.281 or later) can assume a role in the same account it runs in, using its own role for nothing but STS calls, and name a session after each developer. The example below names sessions by user ID, and `email` is the alternative value. The setting that does this is `session_name` under the upstream's `assume_role` block:

```yaml
upstreams:
  - provider: bedrock
    region: us-east-1
    auth: {}                           # the gateway's own role: it only calls STS
    assume_role:
      role_arn: arn:aws:iam::123456789012:role/claude-gateway-bedrock-user
      session_name: sub                # or email
```